A developer at a logistics company is building an agent that replans shipping routes over many hours and many steps. She wants the strongest reasoning she can buy without applying to a special access program, and she wonders whether to reach for the top model on day one.

On the Claude API, Anthropic's most capable model open to all customers is Claude Fable 5.2 (`claude-fable-5-2`), the current Fable, built for demanding reasoning and long-horizon agentic work. It is the second step for most workloads, though. She should begin with Claude Opus 5.6 (`claude-opus-5-6`) and run her evals, the test cases that score the agent's plans. If scores disappoint, she raises the effort setting and tests again. Only when Claude Opus 5.6 still falls short at higher effort does she switch the model ID to `claude-fable-5-2`.